An invoice-sorting tool runs as a Cloud Run service, and its author planned to generate a Google token by hand and paste it into the deployment settings so that the service could authenticate to the Claude API. She would prefer that the service get one by itself whenever it needs to.

Under Workload Identity Federation (WIF), a workload exchanges a Google-signed identity token for a short-lived Claude API access token, and the workload can fetch the identity token on demand. The instance metadata server returns one for the attached service account in response to this request:

```text
GET http://metadata.google.internal/computeMetadata/v1/instance/service-accounts/default/identity?audience=https://api.anthropic.com&format=full
Metadata-Flavor: Google
```

The request includes the header `Metadata-Flavor: Google` and is made from inside the workload. The `audience` value is the one registered with Anthropic, and `format=full` adds the `email` claim. Her service then exchanges the result at `POST /v1/oauth/token`.